**What does `aws_iam_role.transcripts_and_review` depend on, and what names does it produce?**

That resource defines the transcripts and review roles, separately from the five roles for retained data, in the Amazon S3 Terraform for Claude Platform's Enterprise Frontier Safeguards (EFS):

```hcl
for_each   = local.transcripts_and_review_roles
depends_on = [aws_s3_bucket_policy.retention, aws_iam_role.anthropic]

name        = "anthropic-efs-${local.role_digest}-${each.key}"
```

It depends on the bucket policy and on the other five roles (`aws_iam_role.anthropic`). A destroy of those five removes these two as well. The roles are named `anthropic-efs-<role_digest>-<role>`, and their policies include the bucket name: `anthropic-efs-transcripts-<bucket_name>` and `anthropic-efs-review-<bucket_name>`.

These lines come from the copy published for review only; your customer runs only the **Connect storage** dialog box's file.